The Claude API restrictions on limited sandboxes in Claude Managed Agents (beta) cover certain calls made from cloud sandboxes with `limited` networking. They matter, for example, when sandbox code does any of the following:

- Uses a key or token from another Claude organization
- Creates or updates agents, sessions, environments, or deployments
- Saves vault credentials or changes memory stores with API calls
- Redeems a fallback credit

These cases assume that the sandbox's `allowed_hosts` setting lets the code reach `api.anthropic.com`.